**README for a sample script: asking Claude to fix `primes.py`**

This sample makes one Messages API call with the Python SDK and prints the response. It shows the opening move of a session with the text editor tool, the tool that lets Claude view and edit text files.

```python
client = anthropic.Anthropic()

response = client.messages.create(
    model="claude-opus-5-6",
    max_tokens=1024,
    tools=[
        {
            "type": "text_editor_20250728",
            "name": "str_replace_based_edit_tool",
            "max_characters": 10000,
        }
    ],
    messages=[
        {
            "role": "user",
            "content": "There's a syntax error in my primes.py file. Can you help me fix it?",
        }
    ],
)

print(response)
```

**The tool entry.** `text_editor_20250728` states which version of the tool is in use and goes under `type`. The tool is called `str_replace_based_edit_tool`, which goes under `name`. The optional `max_characters` sets a limit of 10,000 characters for a file view and needs this tool version or a later one.

**What the output shows.** In the documented flow, `claude-opus-5-6` examines before it modifies. It assesses what it must look at, and the response contains a `tool_use` content block whose command is `view`, aimed at a file or a directory. The script stops there; running that command is the job of the surrounding application.

**Trying another model.** Change the `model` argument to any supported ID. Apart from several Claude 4-series models, the choices are `claude-opus-5`, `claude-opus-5-5`, `claude-sonnet-5`, `claude-sonnet-5-5`, `claude-sonnet-5-6`, `claude-haiku-5-5`, `claude-fable-5`, `claude-fable-5-1`, `claude-fable-5-2`, `claude-mythos-5`, `claude-mythos-5-1`, `claude-mythos-5-2` and `claude-mythos-preview`.